An energy cooperative's developer, Jonas, generates several screens with the Claude API, and they do not look like parts of one product. He needs a theme-constraint prompt: a block that locks in a specific aesthetic for consistent theming across generations. The Claude Cookbook guide "Prompting for frontend aesthetics" (October 21, 2025) appends such a block to the base system prompt. This shortened form of its Python SDK notebook uses `claude-sonnet-5-5`:

```python
import os
from anthropic import Anthropic

client = Anthropic(api_key=os.environ.get("ANTHROPIC_API_KEY"))

def generate_html_with_claude(system_prompt, user_prompt):
    full_response = ""
    with client.messages.stream(
        model="claude-sonnet-5-5",
        max_tokens=64000,
        system=system_prompt,
        messages=[{"role": "user", "content": user_prompt}],
    ) as stream:
        for text in stream.text_stream:
            full_response += text
    # the full helper then extracts the HTML, saves it and opens it

BASE_SYSTEM_PROMPT = """
You are an expert frontend engineer skilled at crafting beautiful, performant frontend applications.
"""  # opening line only

SOLARPUNK_THEME_PROMPT = """
<always_use_solarpunk_theme>
Always design with Solarpunk aesthetic:
- Warm, optimistic color palettes (greens, golds, earth tones)
- Organic shapes mixed with technical elements
- Nature-inspired patterns and textures
- Bright, hopeful atmosphere
- Retro-futuristic typography
</always_use_solarpunk_theme>
"""

generate_html_with_claude(
    BASE_SYSTEM_PROMPT + "\n\n" + SOLARPUNK_THEME_PROMPT,
    "Create a dashboard for renewable energy monitoring",
)
```

Jonas keeps the same system prompt for every screen and changes only the user request.